**Questions and Answers on Claude Code Plugin Layout**

The answers below reflect the plugin-structure skill in the plugin-dev plugin of Anthropic's anthropics/claude-plugins-official repository.

*Which file or folder holds which part of a plugin?*
The required manifest is `.claude-plugin/plugin.json`. Slash commands go in `commands/` and subagent definitions in `agents/`, both as .md files. Each skill gets a subdirectory of `skills/` with a required `SKILL.md`. Event handlers are configured in `hooks/hooks.json`, MCP servers are defined in `.mcp.json`, and `scripts/` holds helper scripts and utilities.

*Does every plugin need all of those directories?*
No. Components are optional, and the rule is to create a directory only for a component that the plugin actually uses.

*How should files and folders be named?*
Kebab-case, meaning lowercase with hyphens, applies to all directory and file names, as in `code-reviewer.md` or `database-migrations/`.

*Can components live somewhere other than the default directory?*
Yes. The manifest fields `commands`, `agents`, `hooks` and `mcpServers` accept custom paths, such as `"hooks": "./config/hooks.json"` or `"mcpServers": "./.mcp.json"`.

*Does setting `"commands": "./custom-commands"` switch off the `commands/` directory?*
It does not. Custom paths add to the defaults, so components found in either place will load.

*What makes a custom path valid?*
The path has to be relative to the plugin root and has to start with `./`. An absolute path is not allowed, and `custom-commands` written without the leading `./` also breaks the rule. For multiple locations, an array is supported.